On his first week in a clinic, a student sits down with a new client whose story begins with an eviction and drifts into unpaid wages. He is unsure how to organize his notes so that his professor can use them.

The Legal Clinic plugin for Claude includes a skill named `client-intake` for structured intake. It uses practice-area templates, and it provides cross-area issue spotting, which is relevant when a client's account touches more than one field of law. It also provides conflict flags and triage classification.

What comes out is a formatted case summary. The plugin's listing assigns the next steps to people: the student analyzes the summary, and the professor reviews it. So the student would run `client-intake`, work through the resulting summary himself, and have it reviewed by his professor.